**`ant` CLI 1.30.0: the `ant apply` command**

Version 1.30.0 of the `ant` CLI, released on September 3, 2026, added `ant apply`. The command reads resource descriptions from files in a repository and creates or updates the matching agents, environments, skills, memory stores, and deployments on Claude Platform.

```bash
ant apply
```

Each run prints a plan for you to approve. The command also writes a lockfile named `claude-lock.json`. Commit that file, because later runs on your own machine or in CI rely on it to update the same resources instead of creating new ones.